Marcus is reviewing a colleague's pull request at an online bookstore. It creates an Anthropic Workspace with nothing but a name, and he wonders where the data will be stored and which geographic settings requests will get when the file says nothing about them.

In the Anthropic Terraform provider, those settings belong to `data_residency`, an optional argument of the `anthropic_workspace` resource. When it is omitted, three defaults apply:

- `workspace_geo: "us"`, the region for workspace data storage
- `allowed_inference_geos: "unrestricted"`, which allows all inference geos
- `default_inference_geo: "global"`, the geo applied when requests omit the parameter

One behavior matters for Marcus's later reviews. Removing `data_residency` from the configuration of an existing workspace keeps the current value, so deleting those lines does not bring the defaults back.